The Fastly Agent Toolkit is a plugin made by Fastly and listed in the Claude plugin marketplace. Its listing describes it as "Fastly development tools and platform skills". The plugin is a collection of six specialized skills, and together they give a coding agent deep knowledge of the Fastly edge cloud platform.